The five-hour reset is one type of limit reset, the occasional offer that restores usage on eligible Claude plans. As soon as it is used, the five-hour session limit goes back to full. It can be applied before that limit has been reached, but it can't be undone afterward. The other two types of limit reset are the weekly reset and the Fable limit reset.